**Looking at what is written as well as where**

Sofia builds internal tools for a bakery chain. Her Claude Code plugin checks the location of file writes, but she once pasted a token into a config file and wants the text inspected too, including during edits.

The hook migration guide in the plugin-dev toolkit replaces its path-checking script with a prompt hook, in which an LLM applies written criteria. The matcher is `"Write|Edit"`:

```json
{
  "PreToolUse": [
    {
      "matcher": "Write|Edit",
      "hooks": [
        {
          "type": "prompt",
          "prompt": "File path: $TOOL_INPUT.file_path. Content preview: $TOOL_INPUT.content (first 200 chars). Verify: 1) Not system directories (/etc, /sys, /usr) 2) Not credentials (.env, tokens, secrets) 3) No path traversal 4) Content doesn't expose secrets. Return 'approve' or 'deny'."
        }
      ]
    }
  ]
}
```

The prompt includes both the path and a content preview described as the first 200 chars. According to the guide, this version considers content, handles symlinks and edge cases, and can detect secrets in content.